Priya, a school librarian, is comfortable showing slides but nervous about the moments between them. Looking at a workshop on AI for teachers, she keeps wondering what she should emphasize on each slide and how she is supposed to get the group activities started.

The facilitator guide answers both worries. It is one of the three pieces of the kit in the Claude Academy course "AI Fluency for pK-12: Train the Trainer," and it supplies the key points and the activity setup for every slide of the workshop deck. Its purpose is to let a facilitator run the session with confidence. Priya finds it together with the deck in the lesson "Deck and facilitator guide," where she can read what to stress and how to set up each activity before she stands up to present.